**Q: Some of our devices can't use Cowork. I assumed that means no plugins from our admin marketplace on those machines. True?**

That assumption no longer holds for third-party (3P) deployments of Claude Desktop. Version v1.44121.1, released on 2026-09-02, added installing and updating plugins from admin-configured marketplaces on devices where Cowork isn't available.

Users on those devices have two entry points: the Code tab or the Cowork tab. From either one, they can install a plugin from a marketplace that an admin has configured, and they can update it. If the option doesn't appear on a device, confirm that its copy of Claude Desktop is at v1.44121.1 or later.